**Just checking my understanding: when validating a Zoom webhook, the signature comes in `x-zm-signature` and the timestamp comes in a different header, right?**

Yes, that matches the verification pattern in the Zoom plugin's authentication guide, part of Anthropic's knowledge-work-plugins repository. Two headers are involved. `x-zm-request-timestamp` supplies the timestamp that goes into the signed message, between `v0` and the JSON body. `x-zm-signature` carries the value you check. The request counts as valid only when that header equals the value you computed, which is `v0=` followed by the HMAC-SHA256 hex digest of the message:

```javascript
const expected = `v0=${signature}`;
return req.headers['x-zm-signature'] === expected;
```

Because the `v0=` prefix is part of `expected`, the comparison covers the whole header value and not the bare digest.